An optometry chain wants the Claude API to draft follow-up letters from eye exam records. Its developer assumes that real records must wait on a long email exchange over contracts and has parked the launch ticket.

Only two things must be in place before protected health information (PHI) is sent: a signed Business Associate Agreement (BAA) and a HIPAA-enabled organization. An eligible organization can handle both directly from the Claude Console, first reviewing and executing the BAA, then enabling HIPAA readiness. After that, the letter tool can process PHI through supported API features, which the feature eligibility table lists, while supporting the chain's HIPAA compliance. The Console's role is limited to setup: enabling HIPAA readiness from Console settings is supported, but processing PHI through the Console interface is not covered.